**Identical thinking-block checks on old and new accounts**

Claude API accounts created on or after August 31, 2026 reject stale Claude Sonnet 5.5 thinking blocks by default, and older accounts must opt in. A block is stale when the system prompt, `tools` array or an earlier message has changed since it was generated. To make code behave uniformly regardless of account age, request strict binding explicitly with a beta header and a `block_binding` setting. In Python that means the beta namespace, `client.beta.messages.create`, with your tool definitions in `tools` and history in `messages`:

```python
strict_thinking = {
    "type": "adaptive",
    "display": "summarized",
    "block_binding": {"prefix_mismatch_behavior": "error"},
}
client.beta.messages.create(
    model="claude-sonnet-5-5",
    max_tokens=16000,
    thinking=strict_thinking,
    output_config={"effort": "xhigh"},
    tools=tools,
    betas=["thinking-binding-controls-2026-08-01"],
    messages=messages,
)
```